Testers at a photo-printing service filed a bug: the change log marks a Slack channel as never configured, yet it was spun off from another channel with a model already in place, and a teammate had picked how Claude replies there.

The log is right by the rules of the Claude Tag Activity Feed. The name `is_virtual` in the `updated_fields` of `ccr_agent_updated` says that nobody had stored a setting or attached a Bundle before your API request. Two things don't count as stored settings for that purpose. One is the starting model of a code channel, meaning a channel started from another channel. The other is a reply mode that a person chose in Slack, even when a read returns it.

So `is_virtual` can coexist with both values, and the bug can be closed. The Claude Tag API is in beta for Claude Enterprise organizations only.